A postMessage listener whose origin/type filtering is absent or wrong can stop a Zoom Contact Center web integration from getting the events it expects. Two steps address it, according to the partner-built Zoom plugin in Anthropic's knowledge-work-plugins repository: handle messages strictly, and answer the init and search events that require a response. The plugin's Contact Center web troubleshooting guide lists this problem under the heading "Smart Embed Events Not Received".